**Where to accept the Platform Zero Data Retention terms**

Platforms that offer zero data retention (ZDR) to their own customers, known as end customers, need Anthropic's Platform Zero Data Retention terms accepted before they can get the eligibility list used to check those customers. The person who accepts is an admin of the organization that creates the platform's user profiles, and the terms are under **Programs** in the Verification Portal. The route to the portal depends on where that organization is.

| Organization is on | How to open the Verification Portal |
|---|---|
| The Claude API | Sign in at https://portal.anthropic.com/programs/platform-terms and select the organization. If you use Amazon Bedrock, start in AWS instead. |
| Claude Platform on AWS | Sign in to the Claude Console from AWS with the **Admin** role, go to the Grants or Programs page, and click **Open Verification Portal**. |
| Claude Models on Google Cloud (Anthropic managed) | Open the Claude Console from Google Cloud, go to the Grants or Programs page, and click **Open Verification Portal**. |

Timing matters as much as the route. Terms accepted too early can give ZDR to end customers who aren't eligible. If you offer ZDR from several organizations, separate eligible traffic from other traffic in every one of them before anyone accepts, because acceptance in one linked organization can also turn on ZDR in the others. Unless your organizations are linked, accept in each one.

When the portal doesn't show the terms, ask your account team before continuing. On Claude Models on Google Cloud (Google managed), a project might first need to be linked for **Customer use**, and the account team is who to ask about which project.